**Reaching Blender's Python API in natural language**

A Blender user who wants to approach the program's Python API and documentation through ordinary language can do so by connecting Claude to Blender. The developers of Blender built this link themselves. It is the Blender connector, which Anthropic listed in the Claude changelog among the new connectors that join Claude to the software people already make things in.